**Getting a newly authorized user back into the Zoom client**

Moving a user from the browser into the Zoom client after they approve a Zoom App takes several backend steps. First the backend receives Zoom's redirect at the app's redirect URI, which carries a `code` and a `state`. It checks the state, trades the authorization code for tokens, obtains a deeplink that opens the app, and finally sends the user there. The Zoom Apps SDK OAuth reference in the partner-built Zoom plugin for Claude gives this sequence as the second half of the web-based OAuth flow for initial installs.